A greeting-card generator has a "skip the reasoning" switch for two-line verses. It works on Claude Opus 5 until someone picks the top quality setting, and it fails on every call after a trial move to Claude Sonnet 5.6.

The switch sends this in the Messages API request body:

```json
"thinking": {"type": "disabled"}
```

Acceptance depends on the model and on `output_config.effort`, the setting for thinking depth. Claude Opus 5 accepts `disabled` only at effort `high` or lower; combined with `xhigh` or `max` it returns a 400. Claude Opus 5.6, Claude Sonnet 5.6 and Claude Opus 5.5 always think, so `disabled` returns a 400 at every effort level.

On Opus 5, the app should drop the switch at `xhigh` and `max`. On the three always-thinking models, it should omit `thinking` or send `{"type": "adaptive"}` and steer depth through effort.